**Troubleshooting App Attest in Claude for Foundation Models (Swift, beta, OS 27 betas)**

App Attest is the credential mode selected with `auth: .appAttest(clientID: "clid_...")` on `ClaudeLanguageModel`, the package's entry point for using Claude in Apple's Foundation Models framework.

**Symptom: `ClaudeError.attestationUnsupported` is thrown.** The app is running on a simulator or on hardware without a Secure Enclave. Move to a physical device, or switch `auth:` to `.apiKey("...")` while you work in the simulator. Remove that key before release, since anyone can extract a bundled key from a shipped app. The remaining mode, `.proxied(headers:)`, is for apps with their own backend.

**Symptom: attestation fails on a real device.** Check the setup. The app's team ID and bundle ID must be registered in the Anthropic console, which issues the client ID. The app also needs the entitlement `com.apple.developer.devicecheck.appattest-environment`, and that entitlement requires an explicitly registered App ID.

**Symptom: the first prompt after install is slow, or the failure appears only at that prompt.** A fresh install attests the device with Apple on its first request, which takes a few seconds and happens once per install. Do it at launch:

```swift
try await model.authenticateIfNeeded()
```

The call throws for problems such as an unregistered client ID or an unsupported device. If you relied on `session.prewarm()`, you saw no error because it starts attestation as a fire-and-forget hint and reports nothing.

**Question: does an expired token bring the delay back?** No. Later requests reuse a short-lived token cached in the Keychain. Renewal takes a local Secure Enclave signature plus one short round trip, or two after the app relaunches, and attestation is never repeated.

**Symptom: credentials did not carry over to another device.** This is expected. They are bound to the device and never sync or back up.